**Why would a team that only calls Claude through its cloud provider end up with two sets of credentials after adopting user profiles?**

On Amazon Bedrock, Microsoft Foundry and Claude Models on Google Cloud (Google managed), the user profiles aren't stored on the cloud platform. You create them in an Anthropic organization on another platform, which is usually the Claude API. Which organizations qualify depends on the platform: for Amazon Bedrock and Google-managed Claude, Claude Platform on AWS is an alternative to the Claude API.

The two sets of credentials have separate jobs. Those of the Anthropic organization are only for managing user profiles. Your requests to Claude keep authenticating with the cloud platform's own credentials, as they did before, so the Anthropic organization's credentials never replace them for model calls.